**Can I rename the CloudFormation stack for Enterprise Frontier Safeguards customer-owned storage to fit our naming convention?**

You can't. The template that creates your Amazon S3 bucket, KMS key, and IAM roles for Enterprise Frontier Safeguards (beta) accepts only one stack name, `anthropic-storage-<RoleDigest>`, and refuses anything else. `RoleDigest` is a 20-character value specific to your setup. There's no need to look it up, because it's already in the deploy command.

Copy that command from the **Create in AWS** step of the Claude Console's **Connect storage** dialog and run it exactly as displayed, with the values it filled in for you. A deploy that worked prints `Successfully created/updated stack` together with your stack's name.